If the runner file or anything listed in `_state.json.harness_paths` changes, a hand-written eval runner for a Claude app should stop and stay stopped until the user personally approves again. The Claude API skill requires this sha-based check even in runners written in Python or another project language. Such runners also keep a failure sidecar, a wall-clock limit per case, backoff, resumable rep-aware filenames and the `--variant` / `--model` / `--reps` flags from `runner-scaffold.mjs`. The check is called the harness-integrity gate.